# Four uses of Claude at Zapier, compared

Anthropic's Claude Enterprise case study on Zapier, a fully remote automation company, lists four main ways that its distributed teams applied Claude. They differ in who does the work, which tools are involved and what comes out.

| Area | Who | Tools involved | Result |
|---|---|---|---|
| Content and marketing | Product marketing team | Automated workflows, Google Docs, Slack | Customer-facing content such as blog posts, social media and keynote presentations |
| Engineering | Engineering teams and the CTO | Claude Code; a Slack emoji trigger | Generated code and automated merge requests |
| Strategic research | Reid Robinson, Lead Product Manager of AI | Zapier's Model Context Protocol (MCP) integration, CRM, web search | Context about customers and prospects |
| Customer research and design | Design teams | Claude artifacts | Prototypes shown during customer interviews |

Two of the four hand their output to colleagues for review. In the marketing workflow, Claude drafts the content, saves it to Google Docs and notifies team members in Slack so they can check it. In the system built by Zapier's CTO, an emoji added to a Slack thread prompts Claude to analyze the context, generate code and create a merge request (a proposed code change) for the team to review, all within minutes.

The other two support contact with customers. Ahead of industry events, Robinson asks Claude to research attendees through Zapier's CRM (its customer records system) and web search, which gives him instant context he would not otherwise have. Zapier's designers use artifacts in the interview itself, showing in real time design concepts that would normally take weeks to develop, so potential users can give feedback and the design can be iterated immediately.